**Briefing: how claude-cookbooks handles proposals for new cookbooks**

The `anthropics/claude-cookbooks` repository keeps its guidance for answering proposals in `.claude/commands/review-issue.md`. That command, described as "Review and respond to a GitHub issue", takes an issue number as `$ARGUMENTS` and has Claude help draft a reply based on the repository's community guidelines. A cookbook proposal is an issue suggesting new content or a significant addition.

**Criteria.** After thanking the proposer, Claude weighs the idea against three questions:

- Does it focus directly on Claude API/SDK capabilities?
- Is it practical, with clear educational value?
- Is it differentiated from existing content?

**Outcomes.** When a proposal looks promising, the reply expresses interest and asks clarifying questions if they are needed. When it does not fit, the reply politely explains why and redirects the author to appropriate resources. The command offers this example of a redirect:

> "While [topic] is interesting, we focus on showcasing Claude's native API capabilities. We'd encourage you to think about what specific Claude features you want to demonstrate rather than translating patterns from external frameworks."

**Labels.** Claude also recommends labels. The set it draws on has seven entries:

| Label | Use |
|---|---|
| `bug` | Bug reports |
| `enhancement` | Feature requests or proposals |
| `question` | Questions |
| `documentation` | Docs improvements |
| `duplicate` | Already exists |
| `wontfix` | Won't be addressed |
| `good first issue` | Simple fixes for new contributors |

For a proposal, `enhancement` is the label defined to cover it.